An MCP skill is a skill that an MCP server provides to Claude Code, and it supports less frontmatter than a local skill. Since the server supplies the content, Claude Code ignores eleven fields in it: `allowed-tools`, `disallowed-tools`, `hooks`, `model`, `effort`, `context`, `agent`, `background`, `shell`, `paths`, and `metadata`. Skills from MCP servers require Claude Code v2.1.331 or later, or v2.1.347 or later when they come from claude.ai connectors.